A contracts manager got burned last year when a subscription renewed before anyone cancelled it. Today he also has to work out what a much-amended agreement now says, and get one problem clause in front of the right decision maker.

Anthropic's Claude for Legal covers these jobs in its commercial-legal plugin. `/commercial-legal:renewal-tracker` shows contracts whose cancel-by deadlines fall within 90 days. It can also export the renewal register for Excel, sorted by cancel-by date. `/commercial-legal:amendment-history` traces contract changes across the base agreement and its amendments, which answers his question about how the terms moved. `/commercial-legal:escalation-flagger` routes a contract issue and drafts the ask, meaning the request that goes to whoever must decide. What these commands produce is a draft that an attorney reviews.